The signing authority at an elevator-maintenance firm expires in about two months, and Claude's working connection to the service-history server depends on it. Setup now rejects it, and a developer proposes revoking it right away to start clean.

Revoking would be a mistake here. MCP tunnel setup in Claude Enterprise reports `the CA that you supply is not usable` when your own certificate authority (CA) can't issue a server certificate for that certificate's full 90 days. In this case, follow the procedure to replace your own CA. If the refused CA is the one in use, revoke nothing at this point, because requests fail immediately on any install that still uses a revoked CA.

Other refusals take a different path. When setup rejects the CA for any other reason and a new one is needed, add the new CA to the tunnel before you supply it.